**Q: My understanding is that `/pre-meeting` won't show last meeting's action items as finished unless the CRM says so. True?**

That's right. In the "Since We Last Met" section of the `/pre-meeting` template, part of Anthropic's Claude for Financial Advisors plugin, open action items from the last meeting appear in a table with the action, the assignee (advisor or client) and a status. The status is "unknown — pending CRM" unless the CRM confirms the item is done. The same section lists notable correspondence by date, with a summary and any open request. It also shows custodian alerts that need a reply or are marked urgent, with masked account numbers, and that alerts line is omitted when no custodian is connected.